OTLP/HTTP, the OpenTelemetry protocol carried over HTTP, is the transport Claude for M365 uses to reach a custom collector. The add-ins for Excel, PowerPoint, Word, and Outlook send traces to `{your_url}/v1/traces` and log records to `{your_url}/v1/logs`, where `{your_url}` is the collector's base URL. gRPC is not supported, because of Office WebView constraints. The feature is open to Claude Enterprise organizations and to direct-provider deployments on Amazon Bedrock, Google Cloud Vertex AI, Microsoft Foundry, or an LLM gateway.